**When Claude Code asks users to accept organization settings**

Certain organization settings in Claude for Government, a Telemetry endpoint being one, need the user's consent in Claude Code (early access). The user is asked on first receiving them and again after any change to them, and declining with **No** closes Claude Code. An unattended invocation like `claude -p` skips the question and simply applies the settings. In interactive use, the request carries the title **Managed settings require approval**.